**I'm new to Zoom's API and want to change the settings on just one conference room. Also, is there any call for using the room's controls?**

Yes on both counts. The Zoom Rooms API, according to the endpoint inventory bundled with the Zoom plugin for Claude, reads one room's settings with `GET /rooms/{id}/settings` (operation ID `getZRSettings`) and changes them with `PATCH /rooms/{id}/settings` (`updateZRSettings`).

Room controls have their own path. You send `PATCH /rooms/{id}/events`, whose summary is "Use Zoom Room controls" and whose operation ID is `ZoomRoomsControls`.

These three operations write the path parameter as `{id}`, while neighboring operations such as `GET /rooms/{roomId}` write it as `{roomId}`. All of them are relative to the base URL `https://api.zoom.us/v2`.